**My Claude Code setup works fine when I'm sitting with it. Any reason not to just let it run unattended now? I'm curious what people who've done this say.**

Michael Carpenter of Twilio, who took his Feature Factory development system from manual approvals to headless operation with Claude Code, warns against that jump. He described the temptation as skipping steps and going straight from "this works interactively" to "let it run autonomously." In his view, each intermediate stage teaches you something about how the system fails, and that knowledge is what makes the next stage safe. His own path began with human approval after every pipeline phase and reached no-human-in-the-loop runs by day 45.